**Streaming is the only thing a zero-token request refuses, correct?**

Streaming is one of five. The Claude API returns `invalid_request_error` when `max_tokens: 0`, the setting used to pre-warm the prompt cache without generating output, appears with any of these:

- `stream: true`
- `thinking.type: "enabled"` (extended thinking, accepted only on Claude 4.6 and earlier models and on Claude Mythos Preview)
- `output_config.format`
- `tool_choice` set to `{"type":"tool"}` or `{"type":"any"}`
- placement inside a Message Batches request

Two nearby settings are allowed and belong in the pre-warm. Adaptive thinking (`{"type": "adaptive"}`) and `output_config.effort` should carry the same values as your real traffic, since both are rendered into the prompt and a mismatch can write an entry that real requests never hit.